While building an internal dashboard, a data engineer pulls his organization's token figures and notices that several label fields on a row are empty. He wonders whether the data is broken or whether his request left something out.

In the Claude API's beta organization analytics usage endpoint, GET `/v1/organizations/analytics/usage`, those labels belong to the `BetaAnalyticsUsageGroup` object. That object holds the dimension values that one usage row is broken out by. Each value is null unless its dimension is in `group_by[]`.

A null for a dimension that he never put in `group_by[]` is therefore the documented behavior. To have rows broken out by that dimension, the engineer adds it to `group_by[]`. His dashboard code should also accept null in any `BetaAnalyticsUsageGroup` value whose dimension he did not group by.